**From concepts to a recurring task: the curriculum of a Cowork webinar**

"Building your first workflow with Cowork" is a webinar that Anthropic's Customer Success Team presents on multiple dates. Its purpose is to guide people step by step through the launch of their first Cowork workflow, and its list of topics moves from vocabulary, through a practical build, to automation.

The conceptual material is grouped under "Cowork basics." Here the team explains connectors, skills and plugins, and addresses when Cowork is the one to use and when Chat is.

The practical material centers on a weekly digest. This is a personal summary that pulls together a user's priorities, calendar and updates for the week, and it is the workflow that the session builds live in Cowork.

Automation is the last topic listed, under the title "Making it stick." The digest is converted into a scheduled task, which means that it then runs automatically each week. Alongside scheduling, the team points out where users can find what has been enabled for their organization.

The digest therefore appears in the curriculum twice: first as something assembled in a hands-on build, and then as a task that repeats on a weekly schedule.